**Q: `query()` in the Python SDK only takes a string, doesn't it? Also, what happens if my working directory is wrong?**

The string-only limit ended with version 0.0.16 of the Python Claude Code SDK, which was renamed the Claude Agent SDK in 0.1.0. That release let `query()` accept Message input as well as string prompts, so either form works from 0.0.16.

Version 0.0.16 also addressed your second question: the SDK began raising an explicit error if the cwd, the current working directory, does not exist. If you hit that error, check the path for typos and make sure the directory exists before starting the query.